# Design note: making your own MCP server work with Claude Desktop OAuth sign-in

This note is for a team that runs a remote MCP server, or a gateway in front of one, that administrators add to Claude Desktop as a managed MCP server. Claude Desktop's side of the flow uses PKCE with the `S256` method, a `state` value, and a loopback listener that closes as soon as sign-in succeeds or fails. The server side has four obligations.

**Challenge with `401`.** A request that carries no credentials must get HTTP `401`. Redirecting it to a login page doesn't make Claude Desktop begin sign-in.

**Publish matching protected-resource metadata.** This document describes the MCP server and names its authorization server. Claude Desktop fetches it from the `resource_metadata` URL in the `WWW-Authenticate` header, or from `/.well-known/oauth-protected-resource`. Its `resource` value is sent as the OAuth `resource` parameter and must equal the server URL or a parent path on the same origin. Put your authorization server first in the list. With no such document, Claude Desktop looks on the MCP server's own origin for the authorization server's metadata.

**Keep the issuer consistent.** The `issuer` in `/.well-known/oauth-authorization-server` or `/.well-known/openid-configuration` has to match the authorization server's URL, or sign-in stops. Serve the authorization endpoint over `https`.

**Don't rely on the entry's headers off-origin.** From version 18.35363.0, Claude Desktop attaches `headers` and `headersHelper` output only to requests for the scheme, host and port of the entry's `url`. Naming another server in `oauth` doesn't extend that. Either host sign-in on the MCP server's origin, or let the other origin accept sign-in requests without those headers. When another origin replies `401` or `403`, `main.log` names the omitted headers.